**What do I put in the body when updating a workspace member?**

*I'm new to the Claude API and I'm writing a script that changes people's roles. I assumed the JSON needs the user, the workspace and the role all together. Is that right?*

Only the role goes in the body. The Claude API's Update Workspace Member endpoint, `POST /v1/organizations/workspaces/{workspace_id}/members/{user_id}`, has a single body parameter, `workspace_role`. Its type is `WorkspaceRole`, and its value is the new workspace role for the user. A complete body looks like this:

```json
{
  "workspace_role": "workspace_user"
}
```

The workspace and the user are identified in the URL, through the `workspace_id` and `user_id` path parameters, so your script should build those into the path.